Getting production-quality design work in one's own brand, starting from a plain-language request, is the purpose that Anthropic gives for Claude Design. That claim about quality and branding appears in Anthropic's summary of a Code with Claude session on the tool. The way of working is simple to state: the user writes a description of what they want, and Claude Design returns the output.